**Q: Skeptical question: if one Claude instance writes an Agent Skill and another tests it, why would that produce anything better, and what am I for?**

Each participant contributes something different. The authoring instance, often labeled Claude A, identifies what an agent needs. You provide the domain expertise, such as a rule that test accounts must be excluded from a BigQuery analysis. The testing instance, Claude B, has the Skill loaded and reveals gaps through real usage.

Improvement comes from iterating across those roles. You watch what Claude B does, bring those insights back to Claude A, and refine the Skill. The changes therefore rest on observed behavior rather than on assumptions.